A university lab keeps Claude switched off in its social Slack channel. Hendrik, a graduate student who looks after the lab's Terraform files, thinks the on/off line is clutter and wants to delete it.

He should leave it. In the Anthropic Terraform provider (public beta), the `enabled` setting of `anthropic_beta_claude_tag_slack_channel` says whether Claude is on in a channel set up for Claude Tag. Leaving it out of `settings` clears the stored value, and the channel then inherits one. The result can go either way: Claude can turn on in a channel where it was off, or off in a channel where it was on. Claude is on when nothing sets `enabled`, so clearing the lab's stored `false` can turn it on.

The documentation advises setting `enabled` to the value wanted. For Hendrik's channel that is:

```terraform
settings = {
  enabled = false
}
```